A tester at a language-tutoring company is preparing a trial lesson in the company's iPhone app. The configuration needs to say which Zoom call the app should connect to, and she is unsure what to enter or where to look it up.

The value she needs is `ZOOM_MEETING_NUMBER`. The iOS Meeting SDK reference in the partner-built Zoom plugin (anthropics/knowledge-work-plugins on GitHub) describes it as the meeting identifier and marks it as needed for "Join/start". It therefore applies both when a learner joins the lesson and when a tutor starts it.

The reference names three places where the number can be found: the Zoom invite, the Zoom web portal and the Meetings API. The tester already has the invite for the trial lesson, so she copies the number from it into `ZOOM_MEETING_NUMBER`.